Some experimental features and new model capabilities on Claude Platform can be used before the standard API includes them. The built-in tools of Claude Managed Agents are a case of this: they are in beta, and using them calls for the value `managed-agents-2026-04-01`. The mechanism that grants this kind of early access is called a beta header.